**Permission settings in Claude Code**

Permission settings are a group of keys that Claude Code reads from its settings files. They decide three things: what Claude can do without asking, which permission mode new sessions use by default, and what the classifier behind auto mode allows. The group includes `permissions`, `autoMode`, `autoMode.classifyAllShell`, `disableAutoMode` and `allowManagedPermissionRulesOnly`. Each key has its own scope, so some can go in any settings file while others are read only from user or managed settings, or from managed settings alone.